# Idle connections and version history in Claude Code's Chrome integration

Claude Code drives a visible browser window through the Claude in Chrome extension. In a long session, there may be a stretch without browser activity, after which the browser tools can stop working. The remedy is in the `/chrome` menu: run the command at the Claude Code prompt and select "Reconnect extension".

One error message names an idle condition directly. "Receiving end does not exist" means that the extension's service worker went idle, and the response is the same menu action, `/chrome` followed by "Reconnect extension".

Whether reconnecting helps depends on the installed release of Claude Code. Before v2.1.290, "Reconnect extension" didn't restart a connection that had failed. A user on an earlier version who selects it and still has no browser tools should update Claude Code.

A second version boundary concerns setup on Windows. The first time Chrome integration is enabled, Claude Code opens a browser tab that prompts the user to connect the extension. Before v2.1.211, that tab could fail to open on Windows, and updating Claude Code is the fix when setup pages don't appear.

| Version boundary | Platform | Earlier behavior |
| - | - | - |
| Before v2.1.211 | Windows | The tab prompting you to connect the extension could fail to open |
| Before v2.1.290 | Not limited to a named platform | "Reconnect extension" didn't restart a failed connection |

The installed version is shown by this shell command:

```bash
claude --version
```